An app update is the fix when chat search on an Android device places typed terms in request URLs. Those URLs matter to a Claude Enterprise organization with a customer-managed encryption key (CMEK), because terms sent that way might be logged outside the key. The version to reach is 1.261123 or later of Claude for Android, since anything older has the URL behavior. This number is specific to Android, and the matching threshold on iOS is 1.260916.